The 403 code `api_key_sensitive_actions_disabled` tells an Admin API caller that it sent a sensitive action with an API key. Sensitive actions are requests in a Claude Console organization that can change who has access, weaken protections or move data, and by default no type of API key can perform them. The code appears in the response's `error.details.error_code` field. To fix it, send the same request with an access token, and unset `ANTHROPIC_API_KEY` so that the SDK or the `ant` CLI doesn't send the key again.